Organization Settings → Connectors → Add → Custom → Web is the claude.ai path where an organization admin registers MCP servers reached through MCP Tunnels (private beta), once the tunnel is running. Each server is entered by its tunnel hostname, such as `docs.abcd1234.tunnel.anthropic.com`. The subdomain prefix, `docs` here, matches the route key in the MCP Gateway config. After registration, individual users open Settings → Connectors and click Connect for each MCP server they want to use.